Field technicians at a regional utility use a Claude-based repair assistant from a small vendor. The utility runs its systems out of one cloud account and needs the safety data from its traffic to stay there too. The vendor's first idea is a nightly script that copies files across.

Enterprise Frontier Safeguards (EFS) on Claude Platform covers this directly. A customer's need to keep safety data in its cloud account is a reason to use that customer's own bucket and key. The utility holds a bucket in Amazon S3 or Google Cloud Storage, with an optional key. The vendor attaches them to a workspace linked only to the utility and sends the utility's traffic through it. The vendor accepts a trade-off: the utility's team can read the bucket's Transcripts (readable copies of prompts and responses) and Safety Cases, which show part of the vendor's prompt text.